Before an Owner adds an MCP tunnel connector in Claude Enterprise with OAuth URLs stored on the connector itself, someone has to gather an issuer identifier, a sign-in URL, a token URL, possibly a registration URL, and a list of scopes. Endpoint paths such as `/oauth/token` come verbatim from the metadata that the authorization server (the identity provider) publishes. These values fill **Issuer**, **Authorization endpoint**, **Token endpoint**, **Registration endpoint (optional)** and **Requested scopes**, the fields of the setting named Tunnel OAuth configuration.